**I'm pointing a Claude Platform MCP tunnel at my own server. I assumed `routes` was a YAML list with one dash entry per server. Is that right?**

It isn't a list. In the proxy config for MCP tunnels (research preview), `config/mcp-proxy.yaml`, the `routes` field is a flat map. Each key is a subdomain of your tunnel domain, and each value is the URL of the upstream MCP server that should get that traffic:

```yaml
routes:
  echo: http://hello-mcp:9000
```

That `echo` line points at the sample MCP server, which runs as the `hello-mcp` service in the Docker Compose file. To reach your own server, swap that line for your own subdomain and URL, or add more `subdomain: URL` pairs beside it. Each server must be running and reachable from the host at the address you configure.